Devon administers Claude for an advertising agency. To keep interns out of Claude Code, he built a narrow role with that switch off and assigned it to the interns' group. The interns can still use Claude Code.

On the Claude Enterprise plan, permissions from multiple custom roles are additive. A member in several groups gets the union of all permissions from all their roles, so if any role grants a feature, the member has it. One role can't remove what another grants. The interns also belong to a company-wide group whose role includes Claude Code. Devon has to take the capability out of that broad role and grant it through a separate role for the staff who need it.

Mobile app restrictions work differently. If any of a member's custom roles restricts the Claude Mobile apps, that restriction applies.